Not every Zoom webinar endpoint has a `:master` scope in the granular-scopes reference of the Zoom plugin from Anthropic's knowledge-work-plugins repository. Most show base, `:admin` and `:master` OAuth scopes, but these three stop at `:admin`:

```
List Q&As of a past webinar
  webinar:read:past_qa, webinar:read:past_qa:admin
List webinar participants
  webinar:read:list_past_participants, webinar:read:list_past_participants:admin
Delete a live webinar message
  webinar:delete:live_webinar_chat_message, webinar:delete:live_webinar_chat_message:admin
```